Anthropic's "A guide to the anatomy of effective commerce agents" (September 2, 2026) says that effective evaluation of a commerce agent tests both desired and undesired behaviors. Its rule is to write a negative counterpart for every positive eval case: a "should serve" for every "should refuse," and a "should just do it" for every "should ask." The authors, Ali Shazal and Matthew Koen, describe missing negatives as the most common gap they find in a suite.